A project in Claude Cowork keeps the brand guide and voice rules attached when content work spans more than one campaign. Create it from the parent Content folder, the one that contains campaign folders such as Content / Spring-Launch. This step applies if you expect to produce content across multiple campaigns.